**How can a second notebook use the agent I already made?**

*I built the data analyst on Claude Managed Agents in one Python notebook and want another to pick it up. What do I carry over?*

Three values: the environment ID, the agent ID and the agent version. The Claude Cookbook example writes them to `.env` with `set_key` from python-dotenv, converting the version to a string:

```python
from dotenv import set_key

set_key(".env", "ANALYST_ENV_ID", env.id)
set_key(".env", "ANALYST_AGENT_ID", agent.id)
set_key(".env", "ANALYST_AGENT_VERSION", str(agent.version))
```

Here `env` and `agent` are the objects returned by `client.beta.environments.create` and `client.beta.agents.create`. The other notebook can then start new sessions with those values. Before running these lines, confirm that `.env` is listed in `.gitignore`, and never commit that file.